The source address `anthropics/anthropic` identifies the official Anthropic Terraform provider (beta), which manages Claude Platform resources as code. No second official address exists. Put this value in the `source` argument:

```hcl
terraform {
  required_providers {
    anthropic = {
      source = "anthropics/anthropic"
    }
  }
}
```

The restriction matters because a provider executes with access to your Anthropic credentials. One that was installed from a different address could read those credentials.